Ingrid, an IT manager, has barred a file-sharing site for her team's Slack channels and is drafting a note saying that Claude can no longer touch it in any way. She wants to confirm the claim before sending.

The claim is too broad. In Claude Tag (Claude in Slack) with an Anthropic-hosted environment, a domain block applies when Claude runs a command such as `curl` in the sandbox and that command sends a request through Agent Proxy. It covers those requests in the channels the bundle applies to, while Claude works under its own identity. It doesn't cover every request: web search, for example, isn't governed by blocks, because searching happens on Anthropic's servers. For stronger control, Ingrid should also leave the host out of the network access setting of the environment, the compute configuration that the channels' sessions run in.